**Q: If I remove an earlier import in Claude Desktop on 3P, do my scheduled tasks and memory go with it?**

Scheduled tasks stay when you click **Remove** under **Import history**, and so does other imported data such as memory that doesn't belong to a project.

There is one side effect for tasks. A scheduled task in the Claude tab that belonged to one of the removed projects no longer has a project, and importing a new export file doesn't restore that link.

Project memory is a different case from the memory that stays: in Claude Desktop 20.24353.0 or later, a deleted project's notes are deleted with it. **Remove** can't be undone, and it deletes the sessions, projects, designs, and slide decks from that import.